Memory, not disk, is the place for the identity token (JWT-SVID) that spiffe-helper obtains from Idira Secure Workload Access (SWA) for the Claude API. A VM or bare-metal host uses tmpfs, which a reboot empties, so the service must create the directory on startup; systemd does this with `RuntimeDirectory=swa-agent/anthropic` and `RuntimeDirectoryMode=0700`. A Kubernetes pod shares an `emptyDir` set to `medium: Memory` between the sidecar and application containers. In both cases the memory-backed directory is spiffe-helper's `cert_dir`, `/run/swa-agent/anthropic`.